Late in a funding cycle, a grants administrator is retyping figures from applicants' statements into a spreadsheet and then comparing every cell against the original. He asks a colleague what another funder gained by handing this work to an AI tool. The Patrick J. McGovern Foundation's Claude Enterprise case study reports on exactly that change with Grant Guardian, the foundation's Claude-based tool for reviewing nonprofit finances. Three of its listed results match his trouble. Grant Guardian eliminated hours of manual work transcribing and cross-checking financial documents. It achieved consistent evaluation standards across all grant reviews. It also replaced inefficient spreadsheet processes that were prone to manual error. These are results the case study reports for the foundation, where Claude now extracts the key metrics from submitted materials and arranges them in standardized profiles.